**Retail Boutique Brief → Campaign (canva-creator worked example)**

"Retail Boutique Brief → Campaign" is a worked example that comes with the canva-creator skill in Anthropic's small-business plugin, kept in the GitHub repository anthropics/knowledge-work-plugins. It follows a sample business, Bloom & Thread, a women's clothing boutique in Charleston, SC, and shows a content brief turning into a scheduled social media campaign. The example assumes the shop is on Canva Teams, without Enterprise, and on HubSpot Marketing Hub Professional.